To give a group access to the Security posture page in claude.ai, edit a custom role and open its **Admin permissions** tab. If a **Security posture** row appears there, choose **Can view** or **Can manage** in it. Those two are settings within that row, whereas **Owner access** is a row of its own on the same tab. Both configuring the custom role and assigning it to groups happen in **Organization settings**, on the Roles settings page at https://claude.ai/admin-settings/roles.